**Money ran out halfway through a coding task**

An agent is midway through a long coding task when its Claude Managed Agents (beta) session uses up its spend cap. There is no need to start over, because the sandbox and the session history are still there. The session has only paused. Once the developer changes the budget or removes it, the work paused by the budget continues. This idle state is marked by the `stop_reason` value `budget_reached`.